The `if` field on a Claude Code hook handler is a best-effort filter. It narrows Bash calls by splitting the input into subcommands and comparing them with a pattern such as `Bash(git *)`. When Claude Code can't split the Bash input that way, it runs the hook without applying the pattern at all, so the hook's script can receive commands that the pattern doesn't describe. For this reason, use the permission system, not a hook, to enforce an allow or deny.